**We're planning a delivery app with a styled map, a search box that suggests places, and routes with several stops. Which step-by-step material ships with the Amazon Location Service plugin for Claude?**

The Amazon Location Service plugin bundles detailed implementation guides on four topics, and three of them match your list. One topic is dynamic map rendering, including style customization, markers and popups. A second is text search and nearby search with autocomplete, which fits your suggestion box. Multi-stop route calculation with turn-by-turn navigation is the third. The remaining topic is address input workflows. The plugin is listed in the Claude plugin marketplace on claude.com.